Priya builds payment services at a company that runs Claude Code through Claude Platform on AWS. After updating, she expected a second model to start advising her sessions, but nothing in her terminal looked different.

The feature she wanted is the advisor. Claude Code 2.1.300, released October 14, 2026, added `/advisor` on Claude Platform on AWS, and nothing starts by itself: no advisor runs until she picks one. She can make that choice with the `/advisor` command, the `advisorModel` setting, or the `--advisor` flag.

Her teammate Jonas wants the opposite and prefers to have the feature off entirely. He sets an environment variable before starting Claude Code:

```bash
export CLAUDE_CODE_DISABLE_ADVISOR_TOOL=1
```

With that variable set to `1`, the advisor is turned off.